**Q: Did Terraform half-apply my changes before it printed this? I'm using the Anthropic provider.**

```text
the configured credentials belong to organization 11111111-..., but the
provider is pinned to organization_id = 00000000-...; refusing to plan or
apply. Use credentials for that organization or update organization_id
```

It didn't. This message comes from a check that the Anthropic Terraform provider runs before it plans or applies anything. The provider compares the organization that owns its credentials with the `organization_id` in the provider block, and stops when they differ.

Work out which side is wrong. If the pinned ID is the organization you meant, supply credentials that belong to it. If the credentials are correct and the ID is stale or mistyped, update `organization_id`. The right value appears on the Claude Console's Organization settings page and in `ant auth status`.